**Four sources of truth, ranked by trust**

Anthropic's data team, describing its self-service analytics stack in June 2026, uses the term "sources of truth" for the reference surfaces an agent consults to navigate the data warehouse. They turn a stakeholder's phrase, such as "weekly active users," into a specific, governed entity. The team lists four, roughly from most trusted to least.

1. **Semantic layer.** This holds the compiled metric and dimension definitions. For a question that maps cleanly to a defined metric, the agent calls a function and receives one number, identical to what every other surface in the company produces. Skill instructions structurally require Anthropic's agents to try it first.

2. **Lineage and the transformation graph.** For questions the semantic layer doesn't cover, lineage and table ranking, which is based on number of references, let the agent work out which upstream models feed a concept, which are deprecated and which share grain. It then knows which governed model to aggregate from. This surface is also the backbone of the freshness and provenance signals shown in online validation.

3. **Query corpus.** This is historical SQL from dashboards, notebooks and prior analyses. Raw retrieval access to thousands of those queries moved accuracy by less than a point, since unstructured retrieval couldn't map a new question to the right precedent. The team instead distills the corpus into structured per-domain reference docs and reusable analysis patterns described in skills.

4. **Business context.** The team calls this the layer most teams skip and the one it underrated longest. Without it, an agent answers what was asked but not what was meant. Anthropic supplies a company knowledge graph of indexed docs, roadmaps, decision logs and organizational structure, so the agent can resolve ambient references and ask better clarifying questions.